**Q: Filters on the TRES `platformSettings` query?**

There are four, as documented by the tres-settings-management skill in the TRES Finance plugin. All are optional, and they can be combined.

- `platform`, of type `Platform`, shows settings for a specific chain or exchange.
- `internalAccountId`, an `Int`, shows settings for a specific wallet.
- `settingsId`, a `String`, is an exact match on the storage key.
- `settingsId_Icontains`, also a `String`, is a partial match, so "ethereum" matches a key such as "ethereum_714128".

Of the two string filters, `settingsId` needs the complete storage key, while `settingsId_Icontains` works when you know only part of it.